**Q: Our Claude resources live in a cloud account rather than behind the Claude API. How do I tell Terraform which cloud to target?**

Add the `platform` argument to the `provider "anthropic"` block. The Anthropic Terraform provider recognizes a separate value for each cloud offering:

* `"aws"` selects Claude Platform on AWS.
* `"google_cloud"` selects Claude Models on Google Cloud (Anthropic managed).
* `"bedrock"` selects Claude Managed Agents on Amazon Bedrock.

Two of these run on Amazon infrastructure, so check which product you use before you choose between `"aws"` and `"bedrock"`. Setting `platform` isn't enough by itself, because each platform has other required arguments. Both Amazon options need `aws_region` and `aws_account_id`, and Google Cloud needs `google_cloud_project`. The `workspace_id` argument is required everywhere except Bedrock. The provider's Terraform Registry page lists every argument.